The tooling admin at a game company looks after many repositories, from a throwaway prototype to the core engine. He doesn't want one setting for automated review forced on all of them, and asks whether each can be handled differently.

Anthropic's Code Review, generally available to Claude Team and Enterprise organizations, is tunable per repository. An admin chooses among three review levels: Quick, Standard, and Deep. Standard is the default, so a repository uses it unless an admin picks another level. To change it, he opens the Code Review settings for one repository and selects an option from the Review level menu. Because the choice applies to that repository alone, he could set the prototype to Quick, set the engine to Deep, and leave the rest on Standard.